**Test AI on something you can verify**

An AI assistant's mistakes are easiest to see in a subject where you would notice at once if a vendor, supplier or customer got something wrong. Local zoning rules, licensing requirements in your industry or your own profit margin math all qualify. Prepare on your own first: list two or three facts a decent source must have correct, a misconception people commonly hold, and a point that is hard to explain. That preparation is the opening step of "Testing the edges," a low-stakes way to decide what Claude or any other assistant can be trusted with.